Each host in a Claude Tag credential's `allowed_hosts` must clear the Claude Tag API's checks (beta, Claude Enterprise organizations only). Refused entries are IP addresses, names without a dot, hosts written with a scheme or port, a lone `*`, wildcards covering unrelated owners like `*.com` or `*.github.io`, and hosts that no credential can reach, Anthropic's own being an example. A host or wildcard is also refused if it overlaps a block entry for port 443 in any of your Bundles, even one limited to certain methods or paths.